Finance auditors, security teams, and compliance reviewers are examples of people who need to inspect how a Claude Enterprise organization is configured without altering anything. A custom role can provide that by showing the very pages and settings that a manager of the area sees, while leaving all controls disabled or read-only. The admin permission level that behaves this way is called "Can view." It is chosen area by area when editing the role, and it reaches only members who have their role set to "Custom."